**Avoiding unchecked values in gateway-served settings**

A value written under one of Claude Desktop's six newer key names goes through a Claude apps gateway unchecked, because the gateway simply passes the newer name along. Organizations whose third-party (3P) Claude Desktop settings come from such a gateway should therefore stay with the earlier names there: `coworkEgressAllowedHosts`, `coworkSessionRetentionDays`, `coworkVmDiskSizeGB`, `coworkVmIpv6Enabled`, `coworkEDRIntegration` and `coworkEDRIntegrationVendor`. They correspond, in order, to `allowedEgressHosts`, `taskSessionRetentionDays`, `workspaceVmDiskSizeGB`, `workspaceVmIpv6Enabled`, `workspaceVmEdrPackagePath` and `workspaceVmEdrVendorId`.